Only one Zoom Clips endpoint is listed with a `:master` scope, and it is the one that lists all clips. An app calling it can use `clips:read:list_user_clips:master`, `clips:read:list_user_clips:admin`, or the unsuffixed `clips:read:list_user_clips`. The collaborator, comment, download, single-clip and transfer endpoints have no `:master` entry. That account of the Zoom Clips scopes comes from the granular OAuth scopes reference, `granular-scopes.md`, in the Zoom plugin of Anthropic's knowledge-work-plugins repository.